**Q: How do I turn on reasoning for Claude Haiku 4.5? I figured it works out for itself when to think, like the recent models.**

It doesn't. Claude Haiku 4.5 uses manual extended thinking instead of adaptive thinking. You switch it on by setting `thinking.type` to `"enabled"`, and you control the amount of thinking with `budget_tokens`. Adaptive thinking, where the model chooses how much to think, is what Claude Haiku 5.5 offers. The effort parameter that steers adaptive thinking is also not supported on Claude Haiku 4.5, and the model has no default effort value. For this model, `budget_tokens` is the setting to adjust.